The subpoena-triage skill, found in the litigation-legal plugin of Anthropic's claude-for-legal repository, does not move to quash a subpoena. A motion to quash asks for a subpoena to be set aside, and the skill goes no further than surfacing it as an option for the company that was served. Its stated reason is that "the motion is legal work that requires jurisdiction-specific analysis."